`attachments` is a list that can appear in two different files of a hill-climbing eval run for a Claude app (`/claude-api hillclimb`). On a row of `results.jsonl`, the per-case results file, it holds the case's input artifacts, and the full report viewer places them above the first user turn. On a turn inside a trace file, the JSON record of the conversation, it holds the output artifacts which that turn produced, and the full viewer places them below the turn.